# Comparison: one block, different results

An executor for Claude's browser use tool (`browser_toolset_20260801` on the Claude API) may attach a `browser_state` block, the full list of open tabs plus any `state_changes`, to results of members other than `new_tab`, `switch_tab`, `close_tab` and `list_tabs`. On those other members the block is optional. It is worth sending when tabs opened or closed, the active tab switched, a title or URL changed, or side effects need reporting. Sending it more often costs nothing, because the API skips tab state identical to what it already rendered.

What Claude gets from the block depends on the result that carries it. The Tab Context footer is the API-written tab summary; download lines are the API's one-line renderings of download entries.

| Successful result containing the block | Download lines | Footer |
| --- | --- | --- |
| `left_click` with acknowledgment text | If entries are sent | Yes |
| `screenshot` with image and short text | If entries are sent | Yes |
| `screenshot` with image only, no download entry | None | No |
| `screenshot` with image only, download entry present | Yes, as a new text block | Yes, after the lines |
| `zoom` | If entries are sent | Never |
| Empty `tabs`, call without `tab_id` | If entries are sent | No, as there is no tab to name |

The third row is the one that surprises implementers. For an image-only result nothing is rendered and nothing is remembered, so the tab context waits for the next result that has both text and a block. Adding a sentence like `Screenshot captured.` moves the result into the second row and delivers the change at once.

Where all parts are present, the order is the application's text, a blank line, the download lines in entry order, and the footer last.